# Code review: sandbox network settings in a repository's Claude Code config

A pull request adds this to `.claude/settings.json`, the project settings file for Claude Code:

```json
{
  "sandbox": {
    "network": {
      "strictAllowlist": true,
      "allowedDomains": ["localhost", "github.com"],
      "deniedDomains": ["bitbucket.org"]
    }
  }
}
```

**On `strictAllowlist`:** Remove this line. The key makes the sandbox deny hosts outside the allowlist instead of prompting, but a repository can't turn it on or off. Claude Code takes it from user settings, managed settings, or `--settings`, and it stays on when any of those sets it to `true`.

**On `allowedDomains` in this file:** Project settings may carry this list of pre-allowed hosts, as may user, local, and managed settings, though project and local files have limits. Two cases matter for teammates. Anyone running with `strictAllowlist` on will have the repository's allowlist entries ignored, along with auto mode's per-command allowed domains. Where managed settings set `allowManagedDomainsOnly`, only managed entries form the allowlist.

**On `"localhost"`:** With no port, this entry matches every service on localhost. If one service is the goal, add a `:port` suffix, which limits the entry to that port.

**On `"bitbucket.org"`:** The deny entry blocks that exact host and leaves `ssh.bitbucket.org`, Bitbucket Cloud's SSH host, unblocked. Add `*.bitbucket.org` beside it to cover subdomains. A second spelling with a trailing dot isn't needed, because an entry like `example.com.` blocks the same connections as `example.com`.